`betas=["compact-2026-09-04"]` is how the Claude Python SDK attaches the beta header for keep-tail compaction, the pattern that summarizes older turns and keeps recent ones verbatim. It belongs on two `client.beta.messages.create` calls: the one that compacts the older turns, and the one that continues after the returned block. Here `older` holds the messages before the cut.

```python
summary = client.beta.messages.create(
    model="claude-opus-5-6",
    max_tokens=16000,
    betas=["compact-2026-09-04"],
    messages=older,
    compaction={"type": "summarize"},
)
```